A freelance bookkeeper often gets spreadsheets where a percentage appears as 0.31, the headings scroll out of sight and nobody can say when the figures were pulled. He wants to know what to expect from a client's Claude-built report.

The report-builder skill in Anthropic's small-business plugin lists formatting rules that make its XLSX workbook usable:

- The header row is bold and frozen.
- Currency is formatted as currency and percentages as percentages, not left as raw floats (unformatted decimal numbers).
- Deltas, the changes versus a comparison, get their own column and are not jammed into the value cell.
- Negative numbers appear in parentheses or in red, consistently.
- Each tab has a footer row naming the source and the pull timestamp.

The footer rule answers his question about timing, since every tab states where its data came from and when it was pulled.